MCP Apps are interactive HTML interfaces that Model Context Protocol (MCP) servers return and hosts render in the chat. They fit real-time monitoring, because a dashboard of live metrics, logs or system status needs continuous updates. An MCP App maintains a persistent connection and updates its display as the data changes. The user does not have to ask "what's the status now?" to see current values.